The target of a cloud account link is one particular Anthropic organization: the one the platform uses to create its user profiles, the records that identify its end customers. An AWS account or Google Cloud project should not be linked to any other. If Anthropic has already given the account or project access of its own, the platform talks to its Anthropic account team before linking. The reason is that the link can end that access, and unlinking is not something the platform can do itself.